**Choosing between API access and employee apps on AWS**

An organization working in AWS can reach Claude either by building against an API or by giving employees ready-made apps. For the API route, Anthropic names two choices, Claude Platform on AWS and Claude on Amazon Bedrock. For the apps route, it names Claude Enterprise in AWS Marketplace. These three offerings are what Anthropic groups together on its "Claude on AWS" page.